**Q: An operator just told me "surface looks wrong" with no measurement at all. I assume Claude for Manufacturing refuses to write that up until someone measures something?**

No, it still records the finding. The `ncr-writeup` skill in Claude for Manufacturing, which writes nonconformance reports (NCRs), treats a remark like "surface looks wrong" as a subjective finding and handles it in three moves. It captures the condition as observed, it sets the subjective flag, and it notes that no measurable requirement was cited. The skill does prefer measured conditions where they are possible, such as "Hole diameter 0.512 in" over "hole too big," but a finding with no number behind it is still captured and is marked as subjective.